**Pre-launch checklist: Claude API capacity for a contract-search product, September 2025**

A team preparing to open its Claude Sonnet 4 product to a large waitlist worked through four capacity items.

1. **Confirm the standing rate limits.** A rate limit caps how much an account can use the API. Anthropic had raised the Claude API limits for Claude Sonnet 4 on July 17, 2025, and for Claude Opus 4 on July 24, 2025. The team had usage tier 1–4 rate limits, so both increases had applied immediately, with no action on its part.

2. **Treat long-context traffic as its own item.** The product sent very long contracts through the 1M token context window, which launched in beta for Claude Sonnet 4 on August 12, 2025, on the Claude API and Amazon Bedrock. Rate limits on that window were increased for Claude Sonnet 4 on the Claude API on August 26, 2025, the day the window also reached Vertex AI.

3. **Expect a different error from a sudden jump.** As of August 11, 2025, a sharp increase in usage could run into the API's acceleration limits and produce 429 (`rate_limit_error`) errors. Similar situations had previously produced 529 (`overloaded_error`). An alert written only for 529 would have missed launch-day failures of this kind, so the team added one for 429.

4. **Pick the screen to watch.** Rate limit charts had arrived on the Console Usage page on September 5, 2025. They showed API rate limit usage and caching rates over time, and the team assigned one engineer to follow them while the waitlist opened.